Thirty-day retention belongs on the "All other customers" workspace when a platform offers zero data retention (ZDR) on Covered Models through separate Claude Console workspaces under Legacy ZDR. It is not a troubleshooting tool for the workspace that serves ZDR-eligible customers. If a request there fails, for example a test Covered Model request sent while checking the setup, the retention setting stays as it is. The warning names two errors in the "Eligible customers" workspace: 404 and 400.